The owner of a small bicycle repair shop uses Claude on the Free plan and keeps memory switched off. He has read that Claude offers a monthly look back at a person's usage, and he wants to know whether he has to pay for it.

He does not need a paid plan. As announced in the Claude changelog on July 9, 2026, the monthly recap, called Reflect, is in beta for Free, Pro, Max, and Ultra plans. His plan is on that list.

Two other conditions apply. The recap is offered on the web and in Claude Desktop, so he should use one of those. It also works with memory on, which is the condition he currently misses. To get the recap he would turn memory on and then look under Settings > Wellbeing > Reflect.